**Q: Which size of model should handle which job in a migration run with the Claude Code Migration Kit?**

The feasibility prompt (`prompts/00-feasibility.md`) in Anthropic's Claude Code Migration Kit requires a "Model plan" section that tiers models by blast radius, meaning how far a mistake spreads:

- **Rulebook authorship and amendments:** the largest available model, because this is one-time work and every error replicates into every translated file.
- **Skeptic reviewers:** the largest or mid tier, depending on gap complexity.
- **High-volume translation implementers:** the mid or small tier.
- **Fixers:** the mid tier, since "the compiler is the real referee."

These tiers shape the report's recommendation for your repository, and you make the final choice at the feasibility gate.